**Q: Wouldn't it be safer for Claude to load every Zoom skill in the plugin, just in case? I assumed that's what the router is told to do.**

The instruction is the opposite. The Query Routing Playbook, a reference of the `zoom-general` routing skill in the partner-built Zoom plugin in Anthropic's knowledge-work-plugins repository, ends its sequencing steps with this rule: "Keep the chain minimal; do not add extra skills without explicit need." The chain is the ordered set of skills chosen for a developer's query. Earlier steps are conditional in the same way. `zoom-oauth` joins if any protected resource access is required, and `zoom-webhooks`, `zoom-websockets` and `zoom-rtms` join based on requirements.